**Q: Why do I see STS traffic from Claude Code on Bedrock right before my `awsAuthRefresh` command runs? And does it respect our proxy?**

That traffic is a verification step. `awsAuthRefresh` is the Claude Code setting that holds a command for renewing expired AWS credentials. Before running it, Claude Code makes an STS `GetCallerIdentity` call to confirm that the credentials really are expired. If the call shows that they still work, Claude Code skips your command entirely. As for the proxy, the check is sent through your proxy configuration and honors both `HTTPS_PROXY` and `NO_PROXY`.